Members of a gardening club paste all sorts of links into the chat with the agent that Wendell volunteers to maintain. He would like it to open pages found by its own web searches and leave the pasted links alone. The trouble is where a link came from, not which site it points to.

In Managed Agents, the `web_fetch` tool override has an optional `url_sources` object that controls which sources contribute URLs the tool may fetch. Omitting it allows every source. To exclude URLs in the text of user messages, Wendell sets its `user_input` member to "none":

```json
{
  "type": "agent_toolset_20260401",
  "configs": [
    {"name": "web_fetch", "url_sources": {"user_input": "none"}}
  ]
}
```

He adds this to `tools` on the Claude API's Create Agent endpoint (`POST /v1/agents`), which is in beta and requires the `anthropic-beta` header value `managed-agents-2026-04-01`.